**The quantity in my TRES Cost Basis Stack export doesn't match what the Assets screen shows. I assume that means one of them is broken?**

No, that mismatch is expected. The tres-report-advisor skill in the TRES Finance plugin for Claude Code explains that Cost Basis Stack (Cost Basis Stack Per Wallet, `COST_BASIS_STACK_PER_ACCOUNT`) shows lot-level inventory, meaning the individual tax lots, and not the wallet's current balance. Its quantity can therefore differ from the number in the Assets UI without anything being wrong. When you need to know what a wallet holds right now, the source of truth is the Asset Balances report (`RAW_BALANCES`).